**Questions and answers: getting ready for the auditor walkthrough with Claude Cowork**

*What does Claude hand back after reviewing an audit folder?*

Given folder access in the Claude desktop app, Claude Cowork goes through the entire folder and produces a rename mapping organized by control area, a control area being a category such as Access Control or Incident Response. It also identifies coverage and flags potential gaps. The report can include an inventory of documents by type and a split between well-covered control areas and thin ones.

*What do the flagged gaps look like?*

They name the missing evidence. Examples include no evidence of incident response testing or tabletop exercises, and no restoration test evidence for backup and recovery.

*We already have an audit checklist. Is it useful?*

Yes. Place it in the folder with the other documents. The same goes for an existing control matrix or framework mapping. Claude uses these to categorize documents more accurately.

*How can I prepare for the questions auditors ask in person?*

Have Claude read each policy and write a cheat sheet for the conversation. This prompt produces one:

```
Read our policies folder and create a one-page reference doc. For each
policy: what it covers, last updated date, and the 2-3 key requirements
I should be able to explain.
```

The result is a single page to consult during the walkthrough, with a short entry for every policy in the folder.